**The API rejects a message although the budget isn't reached**

A rejected message doesn't always mean that the budget cap was hit. When you send a message to a Claude Managed Agents (beta) session that uses async tools and the API turns it away, a workspace setting is another thing to check. The API refuses messages for as long as the workspace doesn't allow the session's inference geography.